A name and a color are the two things an organization admin supplies when making a Claude Platform workspace in the Claude Console, and the color serves to identify the workspace visually. Both go on the page at `platform.claude.com/settings/workspaces/new`. The admin reaches it from the Workspaces page (`platform.claude.com/settings/workspaces`) with the **Create workspace** button, and finishes by clicking a button with the same label, **Create workspace**.